**Why Claude Fable 5.2 and Claude Opus 5.6 end up with the same cache read price**

*Fable 5.2 input costs twice what Opus 5.6 input costs, so reading from the prompt cache must cost twice as much too, right?*

It doesn't, because the read price is a percentage of base input and that percentage varies by model. Claude Fable 5.2 charges 2.5% of $8, and Claude Opus 5.6 charges 5% of $4. Both work out to $0.20 per million tokens.

The 2.5% rate covers Claude Fable 5.2, Fable 5.1, Mythos 5.2 and Mythos 5.1. The 5% rate covers Claude Opus 5.6, Opus 5.5, Sonnet 5.6 and Sonnet 5.5, which puts Sonnet 5.6 at $0.10 per million tokens. Other Claude models charge 10% of base input.